**Q: How does Claude decide how much of a Skill to read? Does the whole thing get loaded up front?**

It doesn't. Claude Skills use progressive disclosure, a loading model that reveals a Skill's content in three tiers:

1. **Metadata.** Claude first sees only the Skill's name and description.
2. **Full instructions.** These are under 5k tokens and are loaded when the Skill is relevant to the task.
3. **Linked files.** Additional resources are loaded only if they are needed.

A Skill unrelated to the current request therefore stays at the first tier, and a relevant Skill may still leave its linked files unread. This design keeps operations efficient while making deep expertise available on demand.